Setting a workspace's fallback to `"us"` on Claude Platform still lets a request ask for `"global"`, as long as `"global"` is permitted in that workspace. The fallback, `default_inference_geo`, only fills in when the request is silent and must be chosen from the permitted geos. To stop requests from selecting a geography at all, remove it from the permitted list, `allowed_inference_geos`.